A litigator whose Box storage is not connected can still use the litigation-legal plugin, but has to paste documents in instead of having them pulled automatically. Fixing that takes a different route in each product. Claude Cowork users go to Settings → Connectors → Add → Box and sign in, while Claude Code users add the Box MCP to their config or use `/mcp`. These steps are the sample wording in the `/cold-start-interview` skill of anthropics/claude-for-legal, which directs Claude to give connection instructions for every connector found not connected.